**Q: What makes an AI-native startup hard to copy once it's big?**

Anthropic's Founder's Playbook answers this in its chapter on the Scale stage, the phase after Idea, MVP and Launch. It says the goal should be a defensible moat, meaning an advantage that rivals struggle to replicate, built through accumulated depth. The guide names three origins for that depth. One is the expertise built into the product. Another is how deeply the product integrates with the other tools and platforms its users rely on. The third is proprietary system data and workflows. According to the guide, founders who have been building consistently in one direction, on consistent infrastructure, now have something "genuinely hard to replicate."